**Context is filling up on long Claude Haiku 5.5 runs. How do I shrink it without wrecking earlier reasoning?**

Let the Claude API do the shrinking. Claude Haiku 5.5 has preserved thinking, a check that a replayed `thinking` block still follows the conversation recorded in its `signature`. That comparison uses the conversation as your client sent it, so the API's own threshold compaction and context editing never count as edits. Doing the job yourself is different. Client-side compaction and truncation rewrite earlier turns between requests, so the recomputed record no longer matches. You then lose the reasoning after the edit point (`drop_block`) or the request fails (`error`).